Before recommending new software to her firm, an operations manager wants evidence that investment professionals actually use such tools in daily work instead of trying them once and dropping them. She looks for a reported usage number.

One appears in Anthropic's case study on BlueFlame AI, a company that uses Claude to give small investment teams enterprise-grade analysis of large document sets. The case study reports that BlueFlame's Claude-powered platform supports an average of 30 client queries per day, which it also presents as "30 queries daily" under the label of average client usage. The figure is an average, so individual clients may fall above or below it. She can quote it as the average client usage that the case study reports for BlueFlame, alongside its other reported result of cutting document analysis from 4+ hours to minutes.